To display "Red" while the underlying value is a hex code, a Model Context Protocol (MCP) elicitation field (schema version 2026-07-28) writes the option as an object. The label goes in `title`, and the value goes in `const`:

```json
{ "const": "#FF0000", "title": "Red" }
```

When the MCP examples give such a field a default, they use the value `"#FF0000"` and never the label `"Red"`. Options of this form appear in the two titled enum schemas, `TitledSingleSelectEnumSchema` and `TitledMultiSelectEnumSchema`.